`.analytics.usage` and `.analytics.cost` make up the Usage and Cost Analytics API in Anthropic's SDKs, and they serve Claude Console organizations and Claude Enterprise organizations alike.

```text
client.beta.organization.analytics.usage
client.beta.organization.analytics.cost
```

The parent accessor, `client.beta.organization.analytics`, also hosts the Claude Enterprise Analytics API. That is a separate API, one of the endpoint groups for Claude Enterprise organizations, and the shared accessor does not make the two the same.